Clause-by-Clause Analysis is the part of the `/review-contract` output, in Anthropic's Legal Productivity Plugin, that examines each major clause category and labels it GREEN, YELLOW (negotiate) or RED (escalate). Each entry covers what the contract says, the organization's playbook position, the deviation and the business impact. Specific redline language is supplied only for YELLOW or RED clauses.

```
### [Clause Category] -- [GREEN/YELLOW/RED]
**Contract says**: [summary of the provision]
**Playbook position**: [your standard]
**Deviation**: [description of gap]
**Business impact**: [what this means practically]
**Redline suggestion**: [specific language, if YELLOW or RED]
```